**Fetching `install.cmd` when the certificate revocation lookup is blocked**

Claude Code's Windows install script handles blocked revocation lookups for its own downloads by retrying them with best-effort revocation checking, without any action from you. The initial `curl` call that fetches `install.cmd` is yours to fix. If that call stops with `CRYPT_E_REVOCATION_OFFLINE` or `CRYPT_E_NO_REVOCATION_CHECK`, open a Command Prompt and run this version:

```batch
curl --ssl-revoke-best-effort -fsSL https://claude.ai/install.cmd -o install.cmd && install.cmd && del install.cmd
```

The added option is curl's `--ssl-revoke-best-effort`.